A bike-share operator's fleet service rejects Claude's calls. The developer had saved only the raw token and assumed that the word "Bearer" would be placed in front of it.

In the Claude Tag API (beta, Claude Enterprise organizations only), a Bundle credential of type `bearer` adds HTTP headers to Claude's request and replaces existing headers of the same name. Its `headers` field is a list of objects, each with a required `name` and a required, secret `value`. That `value` is the complete header value, so any scheme has to be written into it:

```json
{
  "type": "bearer",
  "headers": [
    {"name": "Authorization", "value": "Bearer YOUR_TOKEN"}
  ]
}
```

This object is the credential's `auth`. A `value` can't begin or end with a space, so the developer also trims stray spaces from the pasted text before sending it.